# Design note: controlling cost in a long agent loop on the Claude API

**Context.** An agent runs many turns, accumulates bulky tool results and ends with a long written answer. Prompt caching is already on, as the first lever should be, since it only changes the price of tokens already sent. This note covers loop and output management, which hurt quality only when overshot. Effort and model tier stay fixed until later, because they change what the model can do.

**Accumulated results.** Server-side context editing or compaction shrinks what the conversation carries forward. A client-side prune at natural boundaries is an alternative on models that don't run the preserved thinking check. On models that do run it, a client-side edit to earlier turns also invalidates later thinking. Every edit breaks the cache from that point, and these levers should be skipped when loops are short or the cleared content is still needed.

**Isolated heavy steps.** A self-contained step with bulky intermediates can go to a subagent, optionally on a cheaper model. This is the wrong choice when the deciding model needs that intermediate context to judge well.

**Occasional hard cases.** The advisor tool lets a cheaper driver model consult a stronger model, which suits mostly routine cases with a few hard ones. It works poorly without a cheap signal to gate the consult, because the driver must then recognize hard cases itself. In the Claude Cookbook cost-optimization guide (August 2026), Haiku with an Opus advisor scored 9/10 and 7/10 on a ten-claim eval.

**The final answer.** Specify the output shape with an example, keep `max_tokens` as a backstop, and define a stop-sequence sentinel, a marker string that ends generation, for early exits.